Prompt suggestions in Claude Code became less frequent under one condition in version 2.1.349. After 8 turns in a row started by background tasks, they appear less often. The change covers cloud sessions, the desktop app and VS Code, and its stated purpose is saving usage until you're back at the session.